`budget_tokens` belongs inside the Claude API `thinking` parameter, where it gives extended thinking a token budget. The field is removed on Fable / Mythos 5/5.1/5.2, Opus 4.7 and later, and Sonnet 5 and later, so a request that includes it gets a 400. Claude Haiku 5.5 also answers it with a 400. Opus 4.6 and Sonnet 4.6 treat it as deprecated. On all of these models the mode to use is adaptive thinking, written in the Python SDK as `thinking={"type": "adaptive"}`.